`ant beta:worker poll`, the `ant` CLI worker for Claude Managed Agents self-hosted sandboxes, is configured through flags. `--workdir` sets the directory that tools operate in and are sandboxed to, defaulting to `.`. `--environment-key` overrides the environment variable, and flags fall back to `ANTHROPIC_ENVIRONMENT_ID` and `ANTHROPIC_ENVIRONMENT_KEY`. Also available are `--unrestricted-paths`, `--max-idle` (default `60s`) and `--log-format`, described by:

```sh
ant beta:worker poll --help
```